`office_metrics` is part of each row returned by the Claude API's List User Activity endpoint (`GET /v1/organizations/analytics/users`), which Claude Enterprise organizations call with a `read:analytics` key. It contains four separate objects, `excel`, `outlook`, `powerpoint` and `word`, and all four share the same six fields, shown here for `excel`:

```json
"excel": {
  "connectors_used_count": 0,
  "distinct_connectors_used_count": 0,
  "distinct_session_count": 0,
  "distinct_skills_used_count": 0,
  "message_count": 0,
  "skills_used_count": 0
}
```